**What does `modernize-status` actually check, step by step?**

The `modernize-status` command in Anthropic's Code Modernization plugin works through four steps. First comes an inventory: it looks in `analysis/$system/` and `modernized/$system*/` (`$system` being the system's name) and builds a table with one row per stage, showing whether each artifact is present and when it was last modified. Second is a staleness check, which flags any artifact older than one it derives from. Third is secrets hygiene, which checks that local secret files are ignored by git and were never tracked or committed. The fourth step is the verdict, three closing lines that say where you are, what is stale and which command to run next.